**Q: I assume connecting Blackbaud to Claude means writing scripts to pull out donor records. I'm a fundraiser, not a developer. Am I right that I'd need to code?**

No, not according to the Blackbaud plugin's listing in the Claude marketplace. The listing says that the Blackbaud MCP server, the component that connects Blackbaud with Claude, brings your nonprofit data into Claude's AI workspace "without writing a single line of code". It names three kinds of information that the server surfaces: constituent details, event records and donation insights. The listing also states that this data is surfaced securely. For a fundraiser, the stated result is access to information on constituents, events and donations in Claude with no programming.